**Worked Example: Following One Access Bug Through Anthropic's Defenses**

Suppose a pull request (PR) contains a flaw that lets one user read another user's data. The case is hypothetical, but the layers it would meet are those that Anthropic Deputy CISO Jason Clinton described on July 21, 2026.

**At the PR.** Review agents examine the change, and any agent that reports the flaw must write a proof that its finding is valid. That requirement built Anthropic's confidence in agent findings, and the share of PRs receiving substantive review comments grew from 16% to 54%. Alongside the agentic scans, static application security testing (SAST) tools post their results directly on the PR.

**In invariant testing.** An invariant is a rule that must always hold. Anthropic runs another round of testing on such rules, and Clinton's example, "user A can never read user B's data," matches this bug. The round triggers additional manual reviews. Anthropic determined that the automated processes it now has would have caught approximately a third of the bugs behind past claude.ai incidents.

**At deployment.** Clinton says fewer vulnerabilities get this far, and those that do rank among the most subtle. He holds that AI models are better at the multi-step, cross-component reasoning that catches a greater percentage of them. As evidence he cites Anthropic's disclosure in February that Claude had discovered and helped fix more than 500 high-severity open-source software vulnerabilities, without naming a model version.

**In production.** A bug that survives still faces a public bug bounty program, red team simulated attacks, and regular scans of dependencies, secrets, supply chain, cloud posture and containers. Claude plays a large role in these standard programs, although Clinton identifies alert triage and code migrations as the larger monitoring changes of AI-native development.